A key with no organization of its own has to state which organization to read each time it calls `GET /v1/organizations/connector_request_blocks/{directory_connector_id}`, the Get Connector Request Block endpoint of the Claude API's beta Connectors API. It does so with a UUID or an `org_`-prefixed ID in the `organization_id` query parameter, which is mandatory for such a key. Only Claude Enterprise organizations have this API, and it is not offered to Claude Platform (Claude Console) organizations or where HIPAA readiness is enabled.